**How long will Claude wait for my tool to finish?**

I'm new to this. My MCP server has a tool that queries a slow backend, and I don't know how many seconds I get before Claude gives up. People will use it from the desktop app and from Claude Code.

**Answer:** That depends on where the call comes from. In claude.ai and Claude Desktop, the timeout for an MCP (Model Context Protocol) tool is 240 seconds per tool call. In Claude Code, the tool call timeout is configurable with `MCP_TOOL_TIMEOUT`. For your desktop users, keep each call under 240 seconds. If the work can outlast the timeout, look at MCP tasks, which let a server accept a job and report its result later.